A git checkout can hold commits yet have no branches. Running `git init`, then `git fetch <url>`, then `git checkout FETCH_HEAD` leaves a detached HEAD with no refs. That state blocks an ultrareview in Claude Code, because the upload is a git bundle and Claude Code needs at least one branch or other ref to build it. Before any cloud session starts, `/code-review ultra` and `claude ultrareview` stop with this message:

```text
Your checkout has no branches (detached HEAD only), which cloud review can't bundle. Create one first — `git checkout -b <name>` — then rerun /code-review ultra.
```